On her first week of outreach, a new community organizer walks through a neighborhood hoping to meet caregivers and cleaners. She finds no factory gate to stand at and no directory to consult, and she asks why these workers are so hard to find.

Ai-jen Poo, Co-founder and President of the National Domestic Workers Alliance (NDWA), described the cause in a Q&A with Anthropic. A person could go into any neighborhood, she said, and not know which homes are also workplaces: "There's no list, no registry." Nobody knows a worker is there except the worker and the boss. Poo said this level of invisibility defines the domestic workforce, and that it defines the challenge of improving working conditions and organizing. She gave it as the reason technology has been such a powerful tool for NDWA.